`anthropic.Anthropic()` creates the Python SDK client, and its `client.messages.create` method sends a request in which Claude can be given a role. In this call to Claude Opus 5.6 (`claude-opus-5-6`), the `system` argument carries the role sentence, `messages` carries the user's question, and `max_tokens` is 1024. The last line prints the response content.

```python
client = anthropic.Anthropic()

message = client.messages.create(
    model="claude-opus-5-6",
    max_tokens=1024,
    system="You are a helpful coding assistant specializing in Python.",
    messages=[
        {"role": "user", "content": "How do I sort a list of dictionaries by key?"}
    ],
)

print(message.content)
```